Helen manages an internal tools team and has a one-sentence idea: an assistant that sits in on calls and keeps track of what was agreed. She has no view yet on which Zoom product should carry it.

The Zoom plugin for Claude, in the `anthropics/knowledge-work-plugins` repository, offers 15 explicit slash workflows, implemented as skills under `skills/`. The one meant for her position is `/start`, which takes a Zoom app idea and routes the user to the right product and build path. The plugin's README gives an example close to her case:

```text
/start Build an internal meeting assistant that joins calls, extracts action items, and stores summaries
```

Helen types `/start` followed by her idea in ordinary words, without having to pick a Zoom product beforehand.